**Q: Can activity from the Claude sidebar in Google's editors flow into our OpenTelemetry collector?**

Yes. Claude for Google Workspace, the beta extension for Google Docs, Sheets, and Slides, supports OpenTelemetry audit export. The condition is that a Claude admin has configured a custom OpenTelemetry collector for Office agents in Organization settings. The "Office agents" name might suggest that it leaves the Google apps out, but that same collector setting covers them.

With the collector configured, sessions from Docs, Sheets, and Slides send it the full audit trail. That trail includes prompts as well as tool inputs and outputs. The setup belongs to a Claude admin, since it lives in Claude's Organization settings.